It is tempting to treat a deliverable's description and grading criteria as session settings, alongside the agent and environment. Claude Managed Agents (beta) models them differently: they form an outcome, and an outcome reaches the session only as an event of type `user.define_outcome`. Consequently `sessions.create()` should never carry `outcome`, `rubric` or `description` as fields. Even the one-round-trip variant follows this rule, because it passes a single `user.define_outcome` event inside `initial_events`.